Knowledge of where a nonprofit keeps everything stays useful weeks later because Claude puts it in memory. With its questions answered and the missing tool connected by the operations lead, Claude takes what it learned about the organization's locations, called the map, and saves it there. This save-to-memory step closes the one-time setup in Claude Academy's "Claude for nonprofits in action: getting started."